Subtext is session replay for AI agents, and its listing in the Claude marketplace describes what an agent does with a Subtext link. The agent jumps to the right moment in the session, inspects screenshots and accessibility trees, diffs DOM state, and reads console and network activity to find the root cause. Afterwards it either files the fix or hands its finding to the human. In the listing's words, "You review the answer, not the replay."